A `user.message` event can go out while scripts and tool calls are open in a Claude Managed Agents session with async tools (beta, header `managed-agents-2026-04-01`). The session doesn't need to be idle, and the API accepts the event at `requires_action` too, though it still rejects a message in a few cases. The message neither allows nor denies a call. It also doesn't close a call or end a script, except after some stops.